To get an executive deck of 10-12 PowerPoint slides, an Excel workbook of detailed calculations and a Markdown document of citations from a single request, a user spells out four things. First comes the market, such as enterprise project management software in North America. Second is the analysis: TAM/SAM/SOM market size calculations with methodology, key market drivers and growth projections, a competitive landscape overview and investment implications. Third is the list of output formats. Last is the instruction "Source all claims." A prompt built this way is written for Claude Cowork, the workspace in Claude.